**Which charts show the company's own financials in the S&P Global earnings preview?**

The first four figures of the `earnings-preview-single` skill's report cover them. Figure 1 is a bar/line combo of quarterly revenue and diluted EPS over 8 quarters. Figure 2 is a dual line chart of gross and operating margin percentages, also over 8 quarters. Figure 3 shows year-over-year revenue growth as bars with green/red conditional coloring. Figure 4 is a table of business segment revenue with the columns Segment, Latest Q Rev ($M), % of Total and y/y Change. All figures in the report are numbered sequentially, and every one has a title and a source line.